The operations director of an engineering firm asks her workspace administrator, Daniel, a plain question: can the company choose which part of the world its Claude requests go to? The firm has the Enterprise Plan, and Daniel had assumed that only developers got that kind of choice.

His first step is to check how the plan is billed. Enterprise Plan users on usage-based billing can select their traffic routing location. Unless otherwise agreed upon or instructed by the customer, Anthropic may route traffic to select countries in the US, Europe, Asia and Australia. Daniel's answer to the director should include Anthropic's two notes alongside that option: data is stored in the US, and Anthropic may also process it for internal processes (safety-related review, product support or incident response, for example) in countries where Anthropic or its affiliates operate.